Hobby beekeepers send questions singly to an advice app: when to add a box, how much syrup to feed. Too many replies are slightly off, and the developer wants better answers without paying for several agents per question.

For a Claude Managed Agents (beta) agent that answers one question at a time, accuracy comes from three changes to that single agent. Give it the documents and tools it needs, such as the club's handbooks. Tell it in its `system` prompt to check its own work before it replies. Raise its effort above the model's default by writing the agent's model as `model: {"id": ..., "effort": ...}`.

One limit applies to two models: on Claude Fable 5.2 and Claude Mythos 5.2, set effort above `high` only where a gain is measured. Extra solver or checker agents are not the remedy, since each extra pass multiplies every answer's cost.